**What does the trailing slash mean in `refs/heads/agent/`?** I inherited a settings file for self-hosted Claude Managed Agents with this block, and I read it as one branch named "agent".

```yaml
git:
  allowed_hostnames:
    - github.com
  allowed_push_refs:
    - refs/heads/agent/
```

It names a group of branches. `git.allowed_push_refs` lists where agents can push, and an entry ending in `/` covers every branch beneath it. With this block, an agent may push to `agent/fix-tests`, while `main` stays off limits. Keep in mind that agents can force push to any of the allowed branches, and only your Git host can block that. If you'd rather agents only read the code, omit `allowed_push_refs` entirely, which makes their access read-only.